**When automation needs an organization owner**

A tagging script that needs a new tag key or a new project can't get either from the Claude Admin API's project tags beta. An organization owner handles several other jobs too: restoring or archiving keys and listed values, choosing **Any value** or **Predefined values only** for a key, requiring a key on newly created projects, and allowing a key on chats and sessions or requiring it on new ones. The owner does those jobs on the tags page in claude.ai, at https://claude.ai/admin-settings/tags.